**Service-account file ignored after adding OAuth keys**

*Our config has a service-account JSON path and a Google OAuth client ID. Claude Desktop ignores the file and logs a multi-credential warning. How do I make the file win?*

In Claude Desktop on 3P with Google Cloud's Agent Platform (formerly Vertex AI), Google sign-in takes precedence when `inferenceVertexOAuthClientId` and `inferenceVertexCredentialsFile` are both set and `inferenceCredentialKind` is unset. The app ignores the credentials file in that case and logs the warning that you saw. You have two ways to force the file. One is to set `inferenceCredentialKind` to `vendor-profile`. The other is to remove the OAuth client keys, `inferenceVertexOAuthClientId` and `inferenceVertexOAuthClientSecret`, so that Google sign-in is no longer configured.